**Testing whether a model-based grader suits a task**

A model-based grader is Claude acting as the scorer of eval outputs in place of a person. According to the Claude Cookbook recipe "Building evals" (March 3, 2024), there is only one way to learn whether such a grader can do a good job on your task, and that is to try it. Run the grader, then read some samples to see whether the task is a good candidate for this style of grading.